Claude has just drafted a first-week plan for Omar's newest hire, and it looks polished enough to send straight to the hiring manager. Omar, an HR business partner, is unsure what to check first.

Results from Claude should be read and evaluated before they are used or shared, a practice that Anthropic's AI Fluency course calls discernment. Having asked Claude to cite sources and state assumptions, Omar checks in this order. He opens each cited file and confirms that dates, names, and systems match. He checks that the plan uses the leave addendum for the hire's location. He compares it with a plan he wrote for an earlier hire. Last, he asks the hiring manager about every item marked "to confirm." If something is wrong, he tells Claude in the same chat and asks it to correct the plan.